`user.mcp_elicitation_response` is the event a client sends to answer an `agent.mcp_elicitation` in Claude Managed Agents on Amazon Bedrock (beta). An elicitation is an MCP server's request that a person act before a tool call can finish. The client first shows the request to the person and then sends the response. The tool call waits until that answer arrives or until a `user.interrupt` reaches the thread. Such an interrupt ends the tool call with an error result, and the service applies no answer after it.